**When the retry lands on a different process**

The process that receives an MCP (Model Context Protocol) tool call may not be the one that receives the client's follow-up call containing the requested answers. A tool that asks for more information therefore has to be written so that it works when two different processes serve the two calls. SDKs and example code need to support this way of working, according to SEP-2322 (Multi Round-Trip Requests, created 2026-02-03), which calls it the new style of elicitation.